A terminal script should show Claude's reasoning summary and then its reply, piece by piece, without waiting for the full response. Passing `end="", flush=True` to `print` writes each piece as it is received, and a label at each block start keeps the parts distinct. With the Anthropic Python SDK and the Claude API:

```python
client = anthropic.Anthropic()

with client.messages.stream(
    model="claude-opus-5-6",
    max_tokens=16000,
    thinking={"type": "adaptive", "display": "summarized"},
    messages=[{"role": "user", "content": "What is 8% tax on $75?"}],
) as stream:
    for event in stream:
        match event.type:
            case "content_block_start":
                print(f"\n[{event.content_block.type}]")
            case "content_block_delta":
                match event.delta.type:
                    case "thinking_delta":
                        print(event.delta.thinking, end="", flush=True)
                    case "text_delta":
                        print(event.delta.text, end="", flush=True)
```

The method that supplies these events is `client.messages.stream`. Expect a pause with Claude Opus 5.6, whose summary comes only after its reasoning finishes.